**An upload was refused although file checks were off**

That outcome is possible in Claude Enterprise Inference hooks: certain failures can refuse a file whichever failure setting is chosen, whether or not the beta file checks are enabled. The reverse surprise exists too. When Anthropic is unable to read the organization's eligibility for Inference hooks, a file passes unchecked despite **Block the request**, with your size limit not applied. Both cases depart from the usual **Failure handling** rule, where **Allow the request** lets a file through and **Block the request** refuses it.